**Code review: a first `def.yml` for Claude Approvals**

A teammate proposes this custom classifier for Claude Approvals, which is in public beta on Team and Enterprise plans. A classifier answers a question about a pull request so that approval rules can depend on the answer.

```yaml
# .claude/classifiers/api_review/def.yml
version: 1
description: "Does this change break the API?"
model: opus
prompt: |
  Decide whether this change breaks the API, and rate the impact.
outputs:
  breaking: { type: criteria, values: [true, false] }
  severity: { type: ordinal, values: [High, Low] }
tools: [labels]
budget: { time: 7200, cost: 2 }
```

**`breaking`:** `true` and `false` can't be values, and neither can `error`, `incomplete`, or `complete`. Use `"yes"` and `"no"` with quotes. A `criteria` output supports only `=` and `!=`, which is enough here.

**`severity`:** No output may have this name, so rename it. Values must be lower-case letters, digits, and `_`, and an `ordinal` list goes least first. Ordinal outputs support all six operators, as do `numeric` outputs, which take whole-number `min` and `max`.

**`labels`:** This repository starts a workflow with secrets from its `safe-to-test` label. Labels added by a run are real, and after a maintainer vouches for a fork's commit, the pull request's text could steer the run into adding that one. Remove the tool.

**`budget`:** The maximum `time` is `3600` seconds, so `7200` gets the maximum and a warning. A `cost` under $5 can stop a run on a large pull request before it answers, and a condition then reads `incomplete`. The stop is based on estimated spend, so the bill can be higher than `cost`.

The revised keys:

```yaml
outputs:
  breaking: { type: criteria, values: ["yes", "no"] }
  impact: { type: ordinal, values: [low, high] }
budget: { time: 3600, cost: 5 }
```